**Our ticket says "upgrade all Anthropic SDKs to 2.0.0" for Claude API version 2026-10-21. Is that right for TypeScript, PHP, Java and C#?** Those are the four we run.

**Answer:** The ticket is wrong for all four, because 2.0.0 is the number for Python, Ruby, Go and the `ant` CLI. The first releases on `2026-10-21` in your languages are these:

| Language | Package | Version |
|---|---|---|
| TypeScript | `@anthropic-ai/sdk` | 1.0.0 |
| PHP | `anthropic-ai/sdk` | 1.0.0 |
| Java | `com.anthropic:anthropic-java` | 3.0.0 |
| C# | `Anthropic` | 13.0.0 |

Add an exception to the ticket for services that call a model numbered 4.6 or lower on Amazon Bedrock. They keep today's SDK version until they switch to a Claude 4.7 or later model.